**Worked example: predicting outcomes under Anthropic Sandbox Runtime settings**

Anthropic Sandbox Runtime (`srt`) is secure-by-default: aimed at common developer use cases, it starts processes with minimal access and leaves the user to open only the holes required. Those choices go in `~/.srt-settings.json`. The project's sample file, used with a sandboxed Model Context Protocol (MCP) server, looks like this:

```json
{
  "filesystem": {
    "denyRead": [],
    "allowWrite": ["."],
    "denyWrite": ["~/sensitive-folder"]
  },
  "network": {
    "allowedDomains": [],
    "deniedDomains": []
  }
}
```

**Case 1: the server writes into `~/sensitive-folder`.** The path appears in `denyWrite`, so the attempt fails with "EPERM: operation not permitted".

**Case 2: the server reads a file.** Reads are allowed everywhere by default, and the empty `denyRead` list removes nothing, so the sandbox permits the read.

**Case 3: the read rules change to deny `/Users` and to include `allowRead: ["."]`, with the working directory inside `/Users`.** The working directory stays readable. Reads use a deny-then-allow pattern in which `allowRead` takes precedence over `denyRead`, so a broad denial can have a specific path re-allowed inside it.

**Case 4: the rules pair `allowRead: ["."]` with `denyRead: ["**/.env"]`.** The `.env` files stay blocked even though they fall inside the allowed region. A `denyRead` entry that is more specific than the surrounding `allowRead` region keeps its effect, and the same holds for `["./secrets"]`.